**Could someone show the whole routine, start to finish, for pulling a Claude Managed Agents session's files onto disk with the Anthropic Java SDK? I only have fragments.**

Make a folder, list the session's files, page through them, skip what can't be downloaded, and save the rest by file ID:

```java
var outDir = Files.createDirectories(Path.of("session_files", session.id()));
var page = client.beta().files().list(FileListParams.builder()
    .scopeId(session.id())
    .addBeta("managed-agents-2026-04-01")
    .build());
for (var entry : page.autoPager()) {
    if (!entry.downloadable().orElse(false)) continue;
    try (var download = client.files().download(entry.id())) {
        Files.copy(download.body(), outDir.resolve(entry.id()), StandardCopyOption.REPLACE_EXISTING);
    }
}
```

The `downloadable()` check is there because files you mounted into the session are listed too. Listing goes through the beta namespace, while downloading uses `client.files()`. If the session has only just gone idle, allow a few seconds for its output files to appear in the list.